The token endpoint of signing in with Claude, a Beta Service, is `https://auth.claude.com/v1/oauth/token`. Two discovery document fields describe what it accepts:

| Field | Values |
| --- | --- |
| `grant_types_supported` | `authorization_code`, `refresh_token` |
| `token_endpoint_auth_methods_supported` | `private_key_jwt`, `client_secret_post`, `none` |

The first row lists the grant types, and the second lists the client authentication methods.